**Output format for recurring Claude Tag posts**

The output format of a recurring Claude Tag task (Claude in Slack) is the shape each scheduled post takes. A monitor or digest posts to the channel repeatedly, so the task should say how long each item is, which status legend to use and what to leave out:

```text
@Claude every 6 hours, check #alerts and post one line per item: 🔴 needs a person, 🟡 watch, 🟢 fine. Skip 🟢 unless something changed.
```

With those three things specified, the channel can read every post at a glance.